**Q: One of my MCP eval tasks can only be answered by modifying a record. If I flag it during verification, can it stay in the file?**

No, flagging it is only the first half. In the MCP Server Evaluation Guide of Anthropic's mcp-builder skill, verification includes a step to flag any operations that require WRITE or DESTRUCTIVE actions, and a later step to remove every `<qa_pair>` that needs them. A `<qa_pair>` is the XML element holding one question and its answer, so the whole entry comes out of the evaluation file. This matches the guide's requirement that questions be answerable with read-only, non-destructive operations.